**Seeing `alt` text instead of a picture in tmux**

When a Claude Code mod shows only `alt` text inside tmux, check the version, the tmux options and the terminal. Drawing there arrived on October 23, 2026, in release 2.1.310. It depends on `focus-events` and `allow-passthrough` being on, and it was reported for kitty, Ghostty, and iTerm2 3.5+ with fullscreen rendering. The element that draws under these conditions is the mod's `Image`.